An agent maintaining a Go log-shipping tool adds a library, and the build stops with a 404 during checksum verification. The library lives on GitHub, but one of its dependencies comes from a little-known domain.

This is expected in a Claude Managed Agents (beta) cloud environment with `limited` networking. There, `proxy.golang.org` and `sum.golang.org` fully serve most modules from well-known public hosts. For any other module, including an indirect dependency, `proxy.golang.org` returns only versions it has already cached, and `sum.golang.org` returns a 404 error, so Go can't add the module to `go.sum`.

A version already recorded in `go.sum` needs no checksum lookup, which explains why existing dependencies avoided the 404 and the new one hit it. If the new version is cached and its host is trusted, the agent can run `go env -w GONOSUMDB=go.example.com` with that host's name.